**Claude Code v2.1.290 and the first-launch login prompt**

Claude Code v2.1.290 marks the point from which an earlier sign-in can skip the login prompt during first-launch setup. Before v2.1.290, the prompt appeared during setup whether or not the user was already signed in. A user on an older version can update Claude Code so that an earlier sign-in, such as one made with `claude auth login`, skips the prompt.